Code that handles server-evaluated tool calls in the Claude Managed Agents beta does not need to reconcile two outcomes. When `evaluation.type` is `"auto"`, the plain string in the top-level `evaluated_permission` and the value at `evaluation.evaluated_permission.type` match. The extra detail about why a call was paused or denied sits beside the nested type as `reason_code`, with values such as `indeterminate` and `high_risk`. Store that code in audit records and use it in conditionals, but keep it out of text shown to end users.